Someone who wants Claude to have authenticated access to their Postgres and MySQL databases can find a connector for that purpose in the Claude marketplace. It is called PlanetScale, and its address is claude.com/marketplace/plugins/planetscale-connector. From that page, the user follows the link labeled "Add to Claude" to add it. The databases in question are the user's own, held within their PlanetScale organizations.